Workflows built with the Claude API, which are predefined series of calls to Claude, are far easier to evaluate and test than agents because the developer knows each exact step. Agents, where Claude plans its own use of a set of basic tools, are more challenging to instrument, test and evaluate. The reason is that the developer often doesn't know what series of steps an agent will execute.